Kofi, a junior developer, rebuilt the Claude Gateway image, pushed it under the same tag as before and ran `terraform apply`. The old version is still serving. He is using the Claude Gateway Terraform module for Cloud Run from the anthropics/claude-code repository and wants to understand what happened.

Two behaviors combine here. Cloud Run resolves an image tag to a digest, the identifier of one exact image, only at the moment a revision is created. And when the `image` attribute in Terraform is unchanged, no new revision gets created. Because Kofi kept the tag, the attribute stayed the same, no revision was made, and the tag was never looked up again.

To deploy the new gateway version, he builds and pushes under a new tag, bumps `image_tag`, and applies.